**Why is `~/.claude/remote-settings.json` just `{}`?**

*I noticed this file on my work laptop and it's basically empty. Did something fail to download? And how often does it update?*

An empty object is normal. `remote-settings.json` is Claude Code's cached copy of your organization's server-managed settings, and it contains `{}` when your organization hasn't configured any. The file exists only when the session fetches those settings, so some machines won't have it at all.

Claude Code checks for updates at startup and then hourly during a session. The retention sweep that deletes files older than `cleanupPeriodDays` doesn't remove it, but Claude Code deletes it when you log out.